Logging code that tries to capture what the executor model asked its advisor model will find no arguments to record. With the beta advisor tool in the Claude Messages API (header `advisor-tool-2026-03-01`), the advisor's context is built server-side from the transcript, and the executor's call signals only timing. The `input` field of the `server_tool_use` block is therefore always an empty object, and nothing can reach the advisor by that route.

```json
{"type": "server_tool_use", "id": "srvtoolu_abc123", "name": "advisor", "input": {}}
```